**Q: When a group has access to a Claude project, how does that show up in the Compliance API's collaborator list?**

It appears as an entry with `type: "group"`. In the response from List project collaborators (`GET /v1/compliance/apps/projects/{project_id}/collaborators`) in the Claude Compliance API, that type marks an RBAC group, meaning a role-based access control group, that was granted a role on the project. The group is identified by `group_id`, a string holding a tagged ID. Alongside it you get `granted_at`, the time access was granted, and `role`, which is `"admin"`, `"editor"`, `"owner"` or `"viewer"`. Read `group_id` for these entries, since `user_id` belongs to the separate `type: "user"` shape.